# Design note: a report of agent-written memory changes on Amazon Bedrock

**Goal.** A curl-based job walks the version history of one memory store and groups agent writes by session. It uses List Memory Versions, a beta endpoint of the Claude API on Amazon Bedrock, in which a version is one recorded change to a memory.

**Authentication.** The job follows Anthropic's example request. Requests are signed with AWS Signature Version 4 (SigV4), with the region and `bedrock` named in the signing flag, the access key ID and secret access key joined by a colon, and the session token sent in its own header:

```bash
--aws-sigv4 "aws:amz:$AWS_REGION:bedrock" \
--user "$AWS_ACCESS_KEY_ID:$AWS_SECRET_ACCESS_KEY" \
-H "x-amz-security-token: $AWS_SESSION_TOKEN"
```

**Paging.** Each 200 response is a JSON object that contains `data`, the array of memory versions ordered newest first, and `next_page`. The cursor is opaque and starts with `page_`. The job passes it unchanged in the `page` query parameter and stops when `next_page` is `null`.

**Selecting agent writes.** The job keeps the versions whose `created_by.type` is `session_actor`, the type used for a write that an agent made through a memory tool. Such an object carries `session_id`, `session_thread_id` and `tool_use_id`, whose values begin with `sesn_`, `sthr_` and `sevt_` respectively. The report groups rows by `session_id` and shows the other two IDs as columns.

**Other authors.** `created_by` can also describe a person who signed in through an identity provider (`person_actor`), an IAM role (`role_actor`), an IAM user, or an AWS account's root user (`root_user_actor`). The job checks the type before it reads the session fields and skips these versions.